**Test results are in, so why did Claude call `wait`?**

One possible cause lies in how the application edited the last `user` message after dropping an empty response. If it appended the job's outcome to text saying the job was still in progress, the Claude API raised no error, but Claude may have followed the stale text. The fix is to replace the block with the outcome alone:

```json
{
  "type": "tool_result",
  "tool_use_id": "toolu_01",
  "content": "Job 12: 227 passed, 1 failed: test_login"
}
```

The block being replaced is the async tool call's first running result.